**A gateway warning about settings that Claude Desktop is dropping**

An admin who starts the gateway and gets a warning about a Claude Desktop setting may be seeing a check introduced on December 8, 2026, in version 2.1.340 of Claude Code. That release made the gateway warn at startup about four settings with a cutoff of December 17, 2026, when Claude Desktop stops accepting them. An example of the four is `chatTabEnabled`.